`lambda_handler` is the Python3 AWS Lambda function in the illustrative serverless code of Anthropic's Code Modernization Playbook. It loops over `event['Records']`, parses each record body as JSON and updates stock in DynamoDB with `update_item`:

```python
for record in event['Records']:
      transaction = json.loads(record['body'])
      # Real-time inventory update with DynamoDB
      response = inventory_table.update_item(
        Key={
          'store_id': transaction['store_id'],
          'product_id': transaction['product_id']
        },
        UpdateExpression="SET qty_on_hand = qty_on_hand + :qty_change",
        ExpressionAttributeValues={
          ':qty_change': Decimal(str(transaction['quantity_change']))
        }
      )
```

When quantity on hand is at or below the reorder point, the function sends a reorder alert immediately rather than waiting for a nightly batch. Errors are logged and re-raised.